Archiving a vault on the Claude API platform also archives the credentials kept in it. Vaults are the workspace-scoped containers that hold agents' credentials for external tools. The Compliance API's `GET /v1/compliance/activities` endpoint reports such an event with the vault's ID in `vault_id` and, optionally, the tagged ID of the vault's workspace (such as "wrkspc_01HX...") in `workspace_id`. The activity type to look for is `platform_vault_archived`.